Running the Linear × Claude Managed Agents bridge locally requires a public URL before anything else, because all the later setup steps use it. The quickstart's checklist in `anthropics/claude-quickstarts` obtains one from a tunnel, either `ngrok http 3000` or `cloudflared tunnel`. The environment file has to exist first, so the developer creates it with `cp .env.example .env`. The tunnel's public URL is then written into that file as `BASE_URL`.